**Q: I'm pretty new to all this and I'm on a Mac. What do I have to install so the Swift language server plugin for Claude Code has its server?**

The plugin, swift-lsp from Anthropic's `anthropics/claude-plugins-official` repository, uses a language server called SourceKit-LSP, which comes with the Swift toolchain. On macOS there are two ways to get it. One is to install Xcode from the App Store. The other is to install Swift with this command:

```bash
brew install swift
```

These are alternatives, so one of them is enough. Once the installation finishes, `sourcekit-lsp` should be available in your PATH.